A lab-notebook app lets the Claude API try backup models for declined prompts. When a refusal still comes back, the response contains token fields the developer never asked for, and sending the token in a copy of the same request isn't accepted.

The fields come from the header. The two server-side fallback betas, `server-side-fallback-2026-07-01` and `server-side-fallback-2026-06-01`, also count as fallback credit betas. A refusal under either one carries the token fields and can return a fallback credit token, even though the request used `fallbacks`, the field that asks for a retry on other models.

The token and `fallbacks` cannot travel together in one request. When the lab-notebook app builds a request that carries a fallback credit token, it has to drop `fallbacks` from that request.